Claude Platform's effort parameter tells one model how many tokens to put into its response. Raising the level makes Claude spend more tokens in exchange for more capability. Lowering it sacrifices some capability and returns output that arrives sooner and costs less. Since the trade between thoroughness and token efficiency happens inside a single model, a developer can adjust it without changing to a different model.